**Q: My understanding is that the PlanetScale plugin for Claude is only a connector, just an MCP server and nothing more. Is that right?**

No, it ships with more than the connector. Alongside the authenticated MCP server that links Claude to your PlanetScale databases, the PlanetScale plugin in the Claude marketplace includes expert database skills for four systems: MySQL, PostgreSQL, Vitess and Neki. Neki is the name of PlanetScale's sharded Postgres offering. So the plugin has two parts: the server, which gives Claude access to your PlanetScale resources, and the skills, which supply database knowledge for those four systems.